**I'm new to Claude Managed Agents. How can I tell when the agent's work is being graded, and why does the first round say 0?**

Watch the session's event stream for `span.outcome_evaluation_start`. In Managed Agents (beta), an outcome is a task with a rubric, and a separate grader scores each iteration of the agent's work. This event means the grader has begun scoring one of those iterations.

It carries `outcome_id`, which identifies the outcome being graded, and `iteration`, which says which round it is. The `iteration` value is 0-indexed, so 0 is the first round and 1 is the second. If your interface shows "Grading round 1" to people, add one to the value before displaying it.